Dana runs internal tooling at a logistics company. She has been asked to find out what employees have typed about their own likes and habits in their settings, across the whole organization, and she wants to fetch it with a script.

Anthropic's Compliance API has an endpoint for this, titled "List organization members' personal preferences". It fits her task because it is addressed to an organization and lists the preferences of that organization's members. The call is a GET request, with the organization identified by the `org_uuid` path parameter:

```
GET /v1/compliance/organizations/{org_uuid}/user_preferences
```

Dana replaces `{org_uuid}` with the identifier of her company's organization and sends the request. Before scheduling the script, she notes in its documentation that this Compliance API endpoint is in beta.